**Any way to check an OAuth credential for my MCP server once it's stored in a Managed Agents vault?**

The McpOauthValidate operation does that. Claude Managed Agents (beta) keeps credentials in vaults that Anthropic manages on your behalf, and this endpoint validates an MCP OAuth credential stored in one:

```
POST /v1/vaults/{vault_id}/credentials/{credential_id}/mcp_oauth_validate
```

The method is POST, and the path needs the vault's ID as well as the credential's ID. Send `anthropic-beta: managed-agents-2026-04-01` along with your `anthropic-version` header and API key. Vaults also hold static bearer tokens for MCP and `environment_variable` credentials, but this operation is defined for the MCP OAuth kind.